# Decision guide: `ClaudeSDKClient`, `query()` or custom tools in the Claude Agent SDK

When building a multi-step agent with the Claude Agent SDK for Python, three questions settle much of the structure. The answers here are illustrated by the Claude Cookbook's vulnerability detection agent (April 22, 2026, `claude-opus-4-7`), which threat-models a C target, finds memory-safety bugs, triages them and writes a report.

**Does the step need an earlier turn in context?** If so, use `ClaudeSDKClient`, which suits conversations. The cookbook's threat model runs a bootstrap turn and then an interview, and the interview depends on having the bootstrap turn available.

**Does the step only need an earlier step's output?** Then call `query()`, which suits one-shots, and pass that output in the prompt. Find, triage and report do not rely on each other's tool transcripts, so stateless calls keep them simpler. Triage shows the pattern. It is a fresh `query()` whose prompt ends with two embedded blocks:

```text
## Threat model
{threat_model}
## Raw findings
{findings_text}
```

With both in hand, the triage agent can test every finding against the code and against the trust boundaries that the threat model describes.

**Does the step need to read files?** Configure the built-in tools before writing your own. With the raw Messages API, the find step would be a hand-written `while stop_reason == "tool_use"` loop with custom file tools. In the Agent SDK, two fields of `ClaudeAgentOptions` replace those tools: `cwd=str(TARGET_DIR)` points the agent at the target directory, and `allowed_tools=["Read", "Grep", "Glob"]` names Claude Code's file tools. That combination is all the scaffolding the find agent has. The cookbook also sets `disallowed_tools=["Bash"]` and keeps the agent read-only. A production version would allow `Bash` to compile and confirm crashes, and that belongs inside a locked-down container.